A hospital administrator built a staffing report and a short presentation in Claude, then realized that the department heads who needed them don't use Claude at all. Anthropic's November 12, 2026 article on Claude Opus 5.5 lists the export formats for exactly this case. Docs made in Claude export to Word, PDF, or Google Docs. Decks made in Claude export to PowerPoint, PDF, or Google Slides. PDF is available for both kinds of file. The administrator can send the staffing report as a Word file to the heads who edit in Word, share it as a Google Doc with those who work there, and hand the presentation over as a PowerPoint file or Google Slides deck for the meeting.